An administrator reviewing an accepted risk may want to know which colleague signed off on it. The Compliance API's Security posture response supplies a user ID and no name or email address; List organization users provides those for current members only. That ID equals the `user_id` of the `actor` on the matching attestation activity. It is returned only to a key holding `read:org_audit`, or holding both `read:compliance_org_data` and `read:compliance_user_data`. The field that carries it is `attested_by`, inside the control's `attestation`.